"Claude doesn't respond in channels that include guests." can appear in a Slack group DM even though the wording says channels. Claude Tag sends it when the group DM includes a Slack guest and the admin's guest setting keeps Claude from replying. To get an answer, start a group DM without the guest, or ask the admin about the guest setting.